Someone chatting with Claude Fable 5.2, coding with it interactively, or handing it everyday knowledge work is well matched to `medium` effort, whose turns finish sooner and use fewer tokens than the next level up. A long run with nobody watching, a research job, agentic work, or a difficult coding problem calls for that next level, `high`. Moving up raised scores on most coding and knowledge-work evaluations tracked by Anthropic. Effort, the setting being chosen here, controls how much the model thinks and how long a turn lasts.